# How to read and challenge a diagnosis from the On-Call Kit agent

In a channel set up with Anthropic's oncall-kit, the Claude on-call agent posts a first-pass diagnosis when an alert fires. These steps follow the kit's onboarding guide, `ONBOARD.md`.

**1. Read the six parts in order.** The layout is the same every time:

- what's happening
- root cause, with a confidence level
- blast radius
- proposed fix
- what was ruled out
- "would change my mind"

**2. Click one evidence link before acting.** Each claim links to the query, panel or diff that supports it. A claim without a link is labeled a hypothesis, and it should be handled as one.

**3. Take the confidence level at face value.** The guide says the level is honest: "Medium" means medium. If you are suspicious, go to the "would change my mind" line, which tells you exactly what to check.

**4. Push back in the thread.** Write as you would to a colleague. The guide's example is:

> "could this be the schema change from noon instead?"

The kit's standing rules require the agent to treat that message as a hypothesis. It must check the idea against the data, return with evidence whichever way the check goes, and never defend its first answer. The guide calls this the design, since you have context that the agent does not.

**5. Report a wrong diagnosis.** Say so in the thread and include what you found. The agent logs the correction. When the mistake exposes a gap in a playbook, one of the markdown files that shape its behavior, it also proposes a playbook fix as a pull request for a human to review.